**Following Claude Sonnet across seven deployment routes**

A team that standardizes on Claude Sonnet and wants keep-tail compaction can learn the platform landscape by tracing that one family. Keep-tail compaction is a beta on the Messages API: older turns become a summary, and the latest turns are resent unchanged after it.

The Claude API has the longest list, 18 models, and it includes Sonnet 5.6, Sonnet 5.5, Sonnet 5 and Sonnet 4.6. Claude Models on Google Cloud (Google managed) and Microsoft Foundry (hosted on Anthropic) each list 17 models, with the same four Sonnet versions.

Amazon Bedrock (bedrock-runtime) comes next at 16. Its two gaps relative to the Claude API are Claude Mythos 5 and Claude Mythos Preview, so all four Sonnet versions remain. This route has its own calling convention: requests go through the InvokeModel API, and the beta `compact-2026-09-04` belongs in the request body.

Claude Platform on AWS lists 14 models. It drops every Mythos entry (Mythos 5.2, Mythos 5.1, Mythos 5 and Mythos Preview) and keeps the Fable, Opus, Sonnet and Haiku models that the Claude API lists, so Sonnet is again complete.

Gaps in the family appear only on the two shortest lists. Plain Amazon Bedrock, with 11 models, has neither Sonnet 5.6 nor Sonnet 4.6. Microsoft Foundry (hosted on Azure), with 7, does list Sonnet 5.6 but lacks Sonnet 4.6.

For the Sonnet team the result is:

- Sonnet 5.5 and Sonnet 5 are listed on all seven routes.
- Sonnet 5.6 is listed on six, with plain Amazon Bedrock as the exception.
- Sonnet 4.6 is listed on five, missing from plain Amazon Bedrock and Azure-hosted Foundry.